A cleanup script for files stored on Claude Platform might look up information about a file and then get rid of it. The Anthropic Ruby SDK covers both jobs in its Files API client. The lookup is `client.files.retrieve_metadata` and the removal is `client.files.delete`, which join `upload`, `download` and `list` as the methods on offer. Running them from Ruby calls for SDK 1.64.0 or newer, and since the Files API has left beta, no beta header is attached.